**Q: We get our Claude access through AWS, and a sister team goes through Google Cloud. Can Claude Code work with those, or is it Anthropic accounts only?**

Claude Code in the terminal works with both Amazon Bedrock and Google Vertex AI. Each needs an environment variable plus that cloud's credentials.

For Amazon Bedrock, set the variable below, configure your AWS credentials, and then run `claude`:

```
export CLAUDE_CODE_USE_BEDROCK=1
```

Your sister team on Google Vertex AI sets this one, configures GCP credentials, and then runs `claude`:

```
export CLAUDE_CODE_USE_VERTEX=1
```

The variable is only one part of the setup, so get the AWS or GCP credentials configured before you launch Claude Code. Anyone unsure how their organization provisioned access should ask their administrator.